The Rivet SDK 5-Minute Preflight Runbook is a checklist that ships in the partner-built Zoom plugin inside Anthropic's `anthropics/knowledge-work-plugins` GitHub repository, at `skills/rivet-sdk/RUNBOOK.md`. Its instruction is to use it before deep debugging of a Zoom Rivet integration, meaning a server-side Node.js app built on `@zoom/rivet`. The runbook describes itself as an operational convention that is recommended. It is not a required skill file, and the entrypoint of the Rivet skill remains `SKILL.md`.